**We're drawing an architecture diagram for a Claude API app that uses both our own `search_database` tool and code execution. Does our backend need a worker for each?**

Only for `search_database`. That one is a user-defined tool: Claude requests it by putting a `tool_use` block in its response, and your application has to run the call itself and send back the output. Code execution belongs to the other category, server-side tools, which run on Anthropic's infrastructure. Nothing about them executes client-side, so your backend needs no worker, interpreter or sandbox for the code Claude writes. You include the tool definition in the request and Claude handles the rest. On the diagram, `search_database` sits inside your system, while code execution sits on Anthropic's side of the API boundary.